Two weeks before her workers' hand-made credential expires, a developer of a language-tutoring app needs a second one for the same agent environment.

The admin CLI of self-hosted Claude Managed Agents does this with `mint-key`. The CLI, `cma-server-admin`, is at the top of the release archive. With `ANTHROPIC_API_KEY` holding the server API key, pipe that key in and pass the environment's ID as `-env`:

```bash
echo "$ANTHROPIC_API_KEY" | ./cma-server-admin mint-key \
  -base-url http://127.0.0.1:8400 -env env_01595EKxaaTTGwwY3kyXdtbs -key-file -
```

The command prints the new environment key. It prints the key's ID and expiry on standard error.

The address `http://127.0.0.1:8400` depends on a port-forward to the server, which must keep running in another terminal. A developer who reaches the server at some other address passes that address as `-base-url` and needs no port-forward.